**Q: I'm writing a typed wrapper around the Claude API's RBAC Groups calls. What object comes back after adding a member, and which fields do I need to model?**

Add RBAC Group Member (`POST /v1/organizations/rbac_groups/{rbac_group_id}/members`) returns an `RBACGroupMember` object with five fields:

- `type`: the object type, always `"rbac_group_member"`
- `created_at`: string, an RFC 3339 timestamp of when the User joined the group
- `email`: string, the User's email
- `rbac_group_id`: string
- `user_id`: string

Those five cover the success response. Your wrapper will only be usable by Claude Enterprise organizations, since the RBAC Groups API is restricted to them, and the call cannot add members to groups an identity provider provisioned (source type `"scim"`).